A corporate development manager at an industrial company has been asked by her board whether buying a smaller rival would raise or lower earnings per share. She also needs to know how much the answer depends on the savings that everyone is promising.

The merger-model skill covers this work. It is part of the investment-banking plugin in Anthropic's GitHub repository anthropics/financial-services, and it builds accretion/dilution analysis for M&A transactions. Accretion means that earnings per share (EPS) rise after the deal, and dilution means that they fall. The skill models three things: pro forma EPS impact, synergy sensitivities and purchase price allocation. It is meant for three occasions: evaluating a potential acquisition, preparing merger consequences analysis for a pitch, or advising on deal terms. Her question is the first kind. She can load the plugin with:

```bash
claude --plugin-dir /path/to/investment-banking
```